Sixty seconds is the gap that Anthropic's C# example for the Claude Message Batches API leaves between status checks:

```csharp
await Task.Delay(TimeSpan.FromSeconds(60));
```

After each pause, the polling loop needs an up-to-date view of the batch. It gets one by overwriting the variable that holds the batch with a freshly fetched object, and the Anthropic C# SDK method that fetches it by ID is `client.Messages.Batches.Retrieve`:

```csharp
batch = await client.Messages.Batches.Retrieve(batch.ID);
```